**PDF support: how a document is extracted**

PDF support in the Claude API prepares a document in two ways before the model analyzes it. The system converts every page into an image, and it also extracts each page's text and supplies that text alongside the matching page image. The model therefore receives the PDF as a combination of text and images. All active Claude models, such as `claude-opus-5-6`, support PDF processing.